The debugging skill that Brendan MacLean uses with Claude Code on Skyline, the MacCoss Lab's protein analysis software, is designed to pull Claude out of what he calls "guess and test" mode. It pushes Claude toward root cause analysis before any fix is attempted. Skills, an open format for giving agents capabilities and expertise, can be triggered manually or automatically, and he tunes his most critical ones with explicit conditions. This skill's description reads:

```
ALWAYS load when investigating bugs, failures, or unexpected behavior.
```